Someone who reports a broken link in Anthropic's claude-cookbooks repository may be thanked, told the problem is confirmed, and asked whether they would submit a pull request using signed commits, with a link to GitHub's documentation on signing commits at https://docs.github.com/en/authentication/managing-commit-signature-verification/signing-commits. Submitting is optional, since the reply adds "no worries - we'll get this fixed" for a reporter who would rather not. That wording comes from the example Bug Report Response in the repository's `review-issue` command.